Three faults make an interactive prompt poor: a vague question, an unclear abbreviation as its short label, and options that say nothing about themselves. All three appear here:

```markdown
Question: "Database?"  // Too vague
Header: "DB"  // Unclear abbreviation
Options:
  - Option 1  // Not descriptive
  - Option 2
```

The good version asks "Which database should we use for this project?", uses "Database" as the header and describes each choice. This contrast comes from the interactive-commands reference of the plugin-dev plugin's command-development skill in anthropics/claude-plugins-official, which covers the AskUserQuestion tool that Claude Code slash commands use to ask users questions.